Users of Nadia's coding-bootcamp help bot ask about their repositories and receive a dump of raw tool output. Her code fetches the data correctly and then shows it directly, skipping the last part of the cycle. In an application that uses the Model Context Protocol (MCP) with Claude, three steps follow a completed tool call. First, once the MCP client has received the CallToolResult (the message in which the MCP server returns a tool's results), the application's server sends those tool results back to Claude. Second, Claude formulates a final answer using that data. Third, the application's server delivers Claude's response to the user. Nadia's fix is to pass the repository data to Claude and show her students the answer Claude writes from it.